A physician-investigator launches a protocol-writing tool for the first time and wonders why it shows a menu and then does nothing further. The pause is intended. When the clinical-trial-protocol-skill from Anthropic's anthropics/life-sciences repository is invoked, it tells Claude to display a welcome menu and then stop and wait for the user's selection. The menu has three options:

1. Research Only, which runs Steps 0-1 (collecting intervention information and researching similar trials).
2. Full Protocol, which runs Steps 0-5 and generates the complete clinical trial protocol.
3. Exit.

His answer decides which workflow runs. Choosing 1 sets `execution_mode = "research_only"`, and choosing 2 sets `execution_mode = "full_protocol"`. Choosing 3 ends the session with "No problem! Restart the skill anytime to continue."